**When a security posture evaluation does not complete**

The Claude Compliance API evaluates security controls at request time, and that evaluation can go wrong in two ways on `GET /v1/compliance/organizations/{organization_id}/security_posture`. If it runs out of time, the status is 504 and sending the request again is allowed. If it cannot be completed, the status is 503, and the client should hold off for as long as the `Retry-After` header says before its next attempt. Only this second error carries an `error_code` inside `error.details`, and the value is `posture_evaluation_failed`.